**Updating a Claude Tag Bundle returns 400 and there's no `error_code` to look up. Where do I even start?**

Start with the error message, and correct whatever it names. In the Claude Tag API, a beta for Claude Enterprise organizations, a `400` without a code means one of two things. Either the input is invalid, or the operation doesn't apply to this channel, workspace, Bundle or organization.

Since yours is a Bundle request, check for these examples of invalid input:

- A repository entry that matches none of the accepted repository entry forms.
- An unknown field in a plugins request.
- An added plugin entry that isn't a plugin ID.

If the input is valid, consider whether the operation applies to the resource that you targeted.